Live bank balances can be viewed through Claude when an accounting firm's client is connected to Xero. Alongside those balances, a user can look into wages journals, journals, fixed assets, invoices, and aged receivables and payables. All of this belongs to the ledger detail features of the Dext connector, listed on the Claude marketplace for accounting and bookkeeping firms.